**`anthropic_skill`: changes that publish versus changes that replace**

This Anthropic Terraform provider resource reacts to edits in two ways. An apply that changes a file publishes a new version, and `latest_version_id` shows the newest one. Changing `display_name`, or the `name` in `SKILL.md`, replaces the skill and deletes all of its versions. Turn off deletion protection before either of those two changes:

```hcl
deletion_protection = false
```

The argument defaults to `true`, and the provider reads it from state, so switching it off must be applied before the replacement.